The Activity tab of a Claude Security project shows whether Claude ran a full or an incremental scan and which specific changes were scoped. Claude Security, in beta for Enterprise plans, makes that choice itself for each follow-up scan after the baseline. Claude checks for changes, reviews them, and sets the scan scope from their risk, their complexity and your scan effort. Your settings, the scope, and how long it has been also affect whether the scan is full or incremental.